**I keep agent view open all day and hate switching terminals to kick off a plain command. Is there a way to do it from that screen?**

Yes. In Claude Code's agent view (`claude agents`, currently in research preview, so shortcuts may change), type `!` as the very first character of the dispatch input, the box at the bottom where you normally describe a new task. The `!` is displayed as a prefix, everything you type after it is taken as the command, and pressing `Enter` starts the job. For example:

```text
!pytest -x
```

This dispatches a background shell job rather than a Claude session. It is the same kind of job you get from your shell with `claude --bg --exec 'pytest -x'`.